The Motherboard connector for Claude can be disconnected at any time. The control for doing so is inside Motherboard, the service knowledge platform for field service teams, under Settings > Connected agents. The connector being removed is the one that gives Claude read-only access to the company's Motherboard workspace under the user's own account and role.